Something in `system`, `tools`, or the earlier messages may differ from what was sent when the model wrote a thinking block. That comparison is how to trace a Claude API 400 `invalid_request_error` that begins like this:

```text
messages.{i}.content.{j}: Invalid `signature` in `thinking` block. The block is bound to a different conversation.
```

The indexes `{i}` and `{j}` locate the first block that failed, which tells the developer which preceding messages to examine. The validation that the returned thinking block did not pass is called the prefix check.